The Claude for Government manifest for Claude for Microsoft 365 (early access) is the XML file that installs Claude in Excel, Word, and PowerPoint. It asks Office for permission to read and change the open document, which is how Claude edits the file a user is working in. The Microsoft 365 admin center and Office list the add-in as **Claude for Government**, while the ribbon button is labeled **Claude**.